Threads, specifically message threads, are the default for the Claude SDK tool runner (beta) in every environment that offers them. The runner, which executes tools and handles the request and response cycle, can also operate without a thread if you prefer. One behavior to plan for inside a thread concerns the rare case where Claude's output doesn't match its schema: some streams then end with an API error.